Leo, a freelance web developer on a Pro plan, just created a fresh cloud setup for Claude Code and touched none of its options. He wants to know whether Claude will be able to download his project's dependencies.

For dependencies on allowlisted package registries, the answer is yes. Every Claude Code cloud environment has exactly one network access level, and that level governs which outbound connections its sessions can make. A newly created environment begins at **Limited** with the **Allow package managers** checkbox ticked. With that combination, sessions reach package registries and the other domains on the default allowlist.

The remaining levels are **None** and **Full**. If Leo later needs a site beyond the allowlist, he can stay on **Limited** and list the domain. Organizations with the unified HIPAA configuration applied have their own network access guidance, which they should read first.